A junior associate has been asked to run an AI opportunity scan on the fund's holdings. Some quarterly reports sit in a folder on her machine, others haven't arrived, and she isn't sure what to type after the command name.

The `ai-readiness` command, part of the private-equity plugin in Anthropic's anthropics/financial-services GitHub repository, accepts either of two inputs. Its argument hint reads:

```
argument-hint: "[path to quarterly materials folder, or company names]"
```

She can supply the path to a folder of quarterly materials, or she can list company names. When a folder or company list is provided, the command instructs Claude to use it.

Leaving the argument empty also works. In that case the command tells Claude to ask which companies to include and to request their latest quarterly materials. She should therefore have the company selection and the most recent quarter's documents ready for that exchange.